Real estate agents, team leads and brokers who already use BoldTrail are the three groups named as the audience for a plugin in the Claude marketplace. Anyone who wants to use it needs an account with BoldTrail, because that account is how they sign in. The plugin in question is called BoldTrail, and it connects Claude to the account used at sign-in.